`anthropic-beta` (a header, with a hyphen) and `anthropic_beta` (a body field, with an underscore) both request Claude beta features on AWS. The header works on Claude Platform on AWS, where beta features pass through subject to some feature limitations. It also works on Amazon Bedrock `bedrock-mantle`. The field goes in the InvokeModel request body on Amazon Bedrock `bedrock-runtime`. Both Bedrock offerings provide only the beta features that Amazon Bedrock supports.